**Applying `.mcp.json` edits without restarting Claude Code**

After changing `.mcp.json`, a user of Claude Code 2.1.139 did not have to restart for the edits to be read. That release, dated May 11, 2026, made them load through the Reconnect option of the `/mcp` command. If reconnecting did not succeed, the URL and the HTTP status were shown as part of the failure.